**Q: I've got a fairly big feature ready for anthropic-sdk-typescript. How should I scope the PR, and what do reviewers want in the description?**

The repository's `CLAUDE.md` contributor guide asks for one logical change per PR, so split a large feature into stacked PRs. A behavior change is ported to the other SDKs with the sibling PRs linked, or you say why it is specific to this language.

The description says what was wrong, with a short before and after, what changed, and how you know it works. It lists every new public name, parameter and option. It also calls out behavior changes, wire-level changes, breaks in hand-written API, divergence from the other SDKs, and anything you could not verify.